**I disabled web search. Is that all the web tooling?**

*My Managed Agents agent only refactors code and has no reason to browse. In Rust I added one config entry for search and moved on.*

There is a second web tool. The agent toolset has both web fetch and web search, and each has its own config type in `anthropic::types::beta::agents` (beta). Turn both off with two `.add_config(...)` calls:

```rust
let toolset = BetaManagedAgentsAgentToolset20260401Params::new()
    .add_config(BetaManagedAgentsWebFetchToolConfigParams::new().enabled(false))
    .add_config(BetaManagedAgentsWebSearchToolConfigParams::new().enabled(false));
```

Then attach the toolset with `.add_tool(toolset)` on the agent's create parameters. Web fetch and web search should be on only when the job needs the web, so a refactoring agent like yours should have both disabled.